**Q: Our pharmacy-chain chatbot routes simple chats to Claude Sonnet 5.6 and harder ones to Claude Opus 5.6. Can I write one trimmed-down medicine-dosing instruction for both?**

No. Anthropic publishes a medication dosing block, a passage of system prompt text wrapped in `<medical_guidance>` tags, and the text differs by model. Claude Fable 5.2, Claude Opus 5.6 and Claude Sonnet 5.6 each have their own version. If people might ask your app about medicine doses, put the block for the model being called into that request's system prompt and copy it exactly as written, with no trimming, merging or paraphrasing. In your router, that means the Sonnet 5.6 block on requests to Claude Sonnet 5.6 and the Opus 5.6 block on requests to Claude Opus 5.6.